**`user_ids[]` on List projects**

`user_ids[]` is the user filter of the List projects endpoint (`GET /v1/compliance/apps/projects`) in Anthropic's Compliance API. The query parameter is optional and takes an array of strings, each one a user ID. To enumerate the IDs, call `GET /v1/compliance/organizations/{org_uuid}/users`, replacing `{org_uuid}` with the UUID of the organization.